A developer building a warehouse scheduling assistant has narrowed the model choice to two: Claude Opus 5.6, the usual starting point for most workloads, and Claude Fable 5.2, the most capable model. He is about to write one of the IDs into the project's configuration and wants to know whether anything should be confirmed first.

One check on Claude Platform depends on how his organization is set up. If the organization uses zero data retention, he should read the data retention requirements before choosing either Claude Opus 5.6 (`claude-opus-5-6`) or Claude Fable 5.2 (`claude-fable-5-2`). The order matters: find out whether zero data retention is in use, review the requirements if it is, and then commit to the model. This check applies to both of his candidates, so moving from one to the other does not remove it.